Phase 4, Plugin Structure Creation, is the step of the `/plugin-dev:create-plugin` command where a new Claude Code plugin gets its name and location. The command belongs to the plugin-dev plugin in the anthropics/claude-plugins-official repository. It instructs Claude to settle on a descriptive name in kebab-case (lowercase words joined by hyphens, as in `plugin-name`). Claude is then told to ask the user "Where should I create the plugin?" and to offer three choices: the current directory, `../new-plugin-name`, or a custom path.